**Why did my plugin folder stop loading when only MCP was locked?**

*Our admin locked just `"mcp"` in Claude Code, not skills. But the plugin I keep in `~/.claude/skills/` has disappeared. Bug?*

That's intended. A plugin folder kept under `~/.claude/skills/` or `.claude/skills/` is called a skills-directory plugin. When an administrator uses the managed setting `strictPluginOnlyCustomization` to lock any surface, whether `"skills"`, `"agents"`, `"hooks"` or `"mcp"`, Claude Code also stops loading skills-directory plugins. The `"skills"` name doesn't have to be in the array. A managed configuration as small as this one is enough to cause what you're seeing:

```json
{
  "strictPluginOnlyCustomization": ["mcp"]
}
```